**Asking Claude Tag for a data warehouse number**

Claude Tag, connected to a team's data warehouse, takes metric requests inside channel threads. Each time you need a number, put the request in the thread where the discussion is taking place. State two things in it: which metric you want and which time period it should cover. A request for signups over last month, for example, supplies both, and the chart comes back in that thread.